Amara, a data analyst, loops over a reply from Claude Sonnet 5.5 and prints `.text` on every piece. Her loop breaks on pieces that keep their content somewhere else, and she wants reasoning and answer in separate notebook cells anyway.

With extended thinking on the Claude API, `response.content` holds several kinds of content blocks, distinguished by `block.type`. A `"thinking"` block carries its text in `block.thinking`. A `"text"` block carries the final answer in `block.text`. A `"redacted_thinking"` block, returned when safety systems flag the reasoning, carries encrypted content in `block.data`. In the Python SDK:

```python
import anthropic

client = anthropic.Anthropic()
response = client.messages.create(
    model="claude-sonnet-5-5",
    max_tokens=16000,
    thinking={"type": "adaptive", "display": "summarized"},
    messages=[{"role": "user", "content": "Explain this sales dip: ..."}],
)
for block in response.content:
    if block.type == "thinking":
        print("Reasoning:", block.thinking)
    elif block.type == "redacted_thinking":
        print("Encrypted, length", len(block.data))
    elif block.type == "text":
        print("Answer:", block.text)
```

Without `"display": "summarized"`, Claude Sonnet 5.5 returns thinking blocks with empty text.